**Why early audio callbacks can go missing in a Zoom Video SDK app**

Early audio callbacks may be missed when audio connects before a Zoom Video SDK session is fully established. The Zoom plugin's guide for Windows states this as a possibility, using the words "may" and "potentially". It traces the risk to one setting applied during session join, `audioOption.connect = true`, and recommends `false` with audio started later in the `onSessionJoin` callback.